Unsure which dated string was the right one, the developer of a food-truck ordering app put every candidate into his Python request, so that Claude could reach the private menu server:

```python
betas=[
    "mcp-client-2026-11-21",
    "mcp-client-2026-09-15",
    "mcp-client-2025-11-20",
]
```

The menu server is exposed through MCP tunnels on Claude Platform, a research preview that connects a workspace to private Model Context Protocol (MCP) servers. Messages API requests to a tunneled server do need a beta header, a value that opts a request into a feature not yet in the standard API. These three values, however, are alternatives rather than a set, and a single one meets the requirement. He can shorten the argument to `client.beta.messages.create` accordingly:

```python
betas=["mcp-client-2026-09-15"]
```

Choosing `mcp-client-2026-11-21` or `mcp-client-2025-11-20` as the lone entry would meet it equally.